**Converting a deck to PDF and loading packages in the `pptx` skill's sandbox**

Two environment rules apply in the sandbox that Anthropic's `pptx` skill (anthropics/skills on GitHub) describes. First, no `npm install` comes before writing the script: according to the skill, `pptxgenjs`, `react-icons`, `react`, `react-dom` and `sharp` are already present, and installing is the fallback only after a failed `require`. Second, calling LibreOffice as plain `soffice` hangs, so converting a deck to PDF goes through a wrapper, `scripts/office/soffice.py`.

```
scripts/office/soffice.py --headless --convert-to pdf deck.pptx
```